Confidence to bet on a new product came from prior experience with Claude, according to Tyler Davis, whose company had already used it in a core product announcements platform. Davis said that having a platform his engineering team was familiar with "made all the difference," that the company might not have taken the bet otherwise, and that Claude let the business go after an entirely new market opportunity. Davis is CEO of LaunchNotes, and the new product was Graph, its developer productivity solution.